**Briefing: the skills and chains of Claude for Manufacturing**

*What it contains.* Claude for Manufacturing is an Anthropic plugin with twelve skills, sorted into six groups. Core has three skills, Supply chain has one, and the other four groups have two each.

| Group | Skills |
|---|---|
| Core | `data-consolidate`, `onboarding`, `custom-connector` |
| Sales | `customer-inquiry-intake`, `quote-build` |
| Quality | `ncr-writeup`, `root-cause-capa` |
| Supply chain | `supplier-quote-request` |
| Operations | `breakdown-diagnosis`, `daily-production-report` |
| Design | `design-space-explore`, `trade-study-report` |

*How the skills link up.* A chain is a path through several skills in a set order. There are five of them.

- **RFQ to quote** runs `customer-inquiry-intake`, then `data-consolidate`, then a design step in Autodesk Fusion, then `quote-build`. It has four gates.
- **Inspection to CAPA** passes from `ncr-writeup` to `root-cause-capa`.
- **Morning plant pulse**, which is scheduled, runs `data-consolidate` followed by `daily-production-report`.
- **Breakdown to next report** goes from `breakdown-diagnosis` to `daily-production-report`.
- **Supplier escape to alternate source** runs `ncr-writeup`, `root-cause-capa` and `supplier-quote-request` in that order.

*The exception on approvals.* A gate is a point where the work pauses for a person's yes. Morning plant pulse is the only chain with no approval gates anywhere in it. It writes to no system of record, and its dashboard lives in the user's own artifact store. The plugin's README gives this as precisely the reason the chain is safe to run unattended overnight.

*Status.* The plugin is a reference implementation, provided AS IS without warranty, and is not actively maintained or monitored.